The Models tab of a role in Claude Enterprise is found at Organization settings > Roles > select a role > Models tab. It contains five settings for that role: model access, an optional effort cap per model, an optional role-level default model, the default effort level, and the "Always start with the default model and effort level" switch. Effort level means how much thinking Claude applies to each response. Configuration that covers the whole organization lives on a separate page, Organization settings > Models.